An e-learning company runs grading agents on Google Kubernetes Engine (GKE) and leaves automatic cluster upgrades on. The infrastructure lead has changed nothing in months and wonders whether Google's upgrades alone could disturb the pods where the agents run their tools.

They can. Self-hosted Claude Managed Agents on GKE relies on the Agent Sandbox add-on, and GKE's automatic upgrades replace the add-on's `v1alpha1` API with `v1beta1`. The sandboxes need to move too.

Migration is required if either of two things still uses `v1alpha1`: the cluster itself, or any install of the sandbox chart. The lead checks the cluster by printing the stored versions of its sandbox resource definitions, and checks each environment's install by reading the API version of the `SandboxTemplate` object in its Helm manifest. If either check shows `v1alpha1`, the GKE version determines the path to follow.